Family-history buffs use a genealogy app that hands long archive searches to an agent on Managed Agents. Its developer wants to stamp a customer tag on every model call the agent makes, so she adds tagging code to her Anthropic SDK client. Only her own API calls get tagged.

Her tagging code is SDK middleware, a hook that runs before the HTTP client sends a request and after it receives the response. With Managed Agents, where middleware support is in beta, the hook runs on the calls that her SDK client makes to the Managed Agents API. The agent's model calls inside its loop take a route that middleware never sees, so no middleware can log them or change them.

She can keep the middleware for annotating and timing her client's own Managed Agents API calls, but tagging the agent's internal model calls is outside its reach.